**When starting a Managed Agents session from Go, how do I say which environment it uses, and can I label it?**

Both are fields on `anthropic.BetaSessionNewParams`, next to `Agent`. `EnvironmentID` takes the ID of an environment you created earlier with `client.Beta.Environments.New`. `Title` gives the session a label and is wrapped in `anthropic.String`.

```go
session, err := client.Beta.Sessions.New(ctx, anthropic.BetaSessionNewParams{
    Agent:         anthropic.BetaSessionNewParamsAgentUnion{OfString: anthropic.String(agent.ID)},
    EnvironmentID: environment.ID,
    Title:         anthropic.String("Quickstart session"),
})
if err != nil {
    panic(err)
}
```

In Anthropic's Go SDK, `environment.ID` is assigned as it is, with no wrapper, and looks like `env_...`. Here `agent` and `environment` are the objects returned by their earlier creation calls.